Consider a trip-planning agent that is midway through comparing hotels when its harness decides the history needs a summary. The agent does not have to stop. It keeps working with the complete message list, exactly as if no summary had been requested, and the harness refrains from editing anything sent earlier. The feature that permits this overlap is on-demand compaction on the Claude API, requested with `"compaction": {"type": "summarize"}` under the beta `compact-2026-09-04`.